Months of analysis sit in a research app that has since closed, and an astronomer is preparing to paste it piece by piece into new Claude chats. He doesn't need to begin by hand.

People who used the Claude Science desktop app, the standalone app that ran on a computer or a Linux server, can go to claude.ai/move-claude-science. There he can add a copy of his app work to Claude or get answers about moving. Claude Science is now part of Claude, where it brings scientific research tools to chats on web, desktop, and mobile.

One condition applies on Team and Enterprise plans: an admin may need to allow the move first. His observatory is on Enterprise, so if he can't add his work, he should ask an admin to allow it.